**Halting a background session from its row**

To end a Claude Code background session immediately while peeking at it, whether it's busy or waiting for your input, you don't have to attach first. Press `Space` on the row in agent view, which is a research preview, and send a reply consisting of nothing but `/stop`. Claude Code acts on it instead of passing it along. This doesn't apply to a shell job, where those characters are forwarded to the command's terminal as typed input, like any other reply.